Event sending in Claude Managed Agents is allowed while a session is `running` or `idle`, and messages are queued and handled in order. Two states narrow this. A session waiting on the client (`stop_reason: requires_action`) or paused at its budget (`budget_reached`) accepts only settle events, which resolve work already in progress: `user.tool_confirmation`, `user.tool_result`, `user.custom_tool_result` and `user.interrupt`. With async tools, a session waiting on the client usually accepts a `user.message` as well.